**Q: I assumed that a scArches query model in scvi-tools starts from blank weights and trains its encoder on my cells. Is that how `load_query_data` works?**

That assumption is mistaken. As the scArches (single-cell architecture surgery) reference in the scvi-tools skill of Anthropic's bio-research plugin describes it, `load_query_data` creates a query model that is initialized with the reference weights.

```python
query_model = scvi.model.SCVI.load_query_data(
    adata_query,
    reference_model
)
```

The arguments are the prepared query data (your new cells) and the pre-trained reference model. According to that reference document, the query model inherits the reference architecture and the reference encoder weights, and those encoder weights are frozen by default. The decoder is the part that is fine-tuned for the query.